**How can a hook tell that a tool came from an MCP server?**

I'd like my TypeScript Agent SDK hooks to treat MCP tools differently. Is there a proper field for that?

There is: `mcp_server`, of type `McpServerProvenance`. It is present on the hook input when the tool comes from an MCP (Model Context Protocol) server. Five input types carry it, those for `PreToolUse`, `PostToolUse`, `PostToolUseFailure`, `PermissionRequest` and `PermissionDenied`, and it is declared as optional:

```typescript
mcp_server?: McpServerProvenance;
```

Check your SDK version first, since the field requires Agent SDK v0.3.274 or later. On an earlier release, a missing `mcp_server` tells you nothing about where the tool came from.